The `[Description]` attribute, placed directly before a parameter, describes that parameter of a tool in the C# Model Context Protocol (MCP) SDK. In the quickstart's `GetAlerts` tool, it explains `string state` as "The US state code to get alerts for." The same attribute also appears next to `McpServerTool` on the method, where it describes the tool as a whole. The `HttpClient client` parameter has no description.

```csharp
[McpServerTool, Description("Get weather alerts for a US state code.")]
public static async Task<string> GetAlerts(
    HttpClient client,
    [Description("The US state code to get alerts for.")] string state)
```